A developer at a publishing house wants to sketch how editors are organizing their Claude work into nested groups. So far she has asked each team for screenshots of their layout.

The Compliance API activity feed (`GET /v1/compliance/activities`) records a `claude_artifact_folder_created` activity when a folder for artifacts is created, whether inside another folder or in none. Two fields give her the structure. `claude_artifact_folder_id` is the tagged ID, in the form "cfld_...", of the new folder. `parent_claude_artifact_folder_id` is the folder it was created directly inside, and it is absent when the new folder was created in no other folder.

```json
{
  "type": "claude_artifact_folder_created",
  "claude_artifact_folder_id": "cfld_...",
  "parent_claude_artifact_folder_id": "cfld_..."
}
```

Her code treats a missing parent as a top-level folder. These records describe placement at creation, and later relocations appear as separate `claude_artifact_folder_moved` activities.